Raising the cap is usually enough to resume a budgeted Claude Managed Agents session, but the change is rejected once the session's usage has come to include a model with no list price. Removing the session budget is then the way to resume, and that removal cannot be undone. The check also applies at creation: a 400 results if the agent, any roster agent or the advisor's model lacks a list price. Such unpriced models cannot be budgeted.